In the Tunnel OAuth configuration of a Claude Enterprise MCP tunnel connector, **Token endpoint** and **Registration endpoint (optional)** don't have to use a tunnel hostname. Either can hold a public `https://` URL that Claude can reach, provided that its origin (scheme, host, and port) is the same as that of **Authorization endpoint**. The two fields accept only that origin or URLs under `tunnel.anthropic.com`, because they are where Claude sends the token exchange and the client credentials.